Before batching a tool-using Claude request, look for the wait tool and for any `tool_result` that carries `status`. A request with either one doesn't qualify for a batch as written, even though tools otherwise work there. Both fall under the heading of async tools, which the Message Batches API (`POST /v1/messages/batches`, the Claude API's asynchronous route for Messages API requests) does not allow.